For a data-cleaning tool written in PHP, a developer wants Claude to work in the cloud with restricted network access while still being able to use package managers. His provisioning has to happen from a setup script.

Claude Managed Agents (beta) describes this with an environment, an object that sessions (individual agent runs) refer to by ID. The Anthropic PHP SDK creates one like this:

```php
$environment = $client->beta->environments->create(
    name: 'my-dev-env',
    config: ['type' => 'cloud', 'networking' => ['type' => 'limited', 'allow_package_managers' => true, 'allow_mcp_servers' => true]],
);
echo "Environment ID: {$environment->id}\n"; // env_...
```

The `config` array selects the `cloud` type and `limited` networking, with package managers and MCP servers both allowed. The returned `$environment->id` begins with `env_`, and he passes it as `environmentID` to `$client->beta->sessions->create`. Where programmatic provisioning is not required, version-controlled files synced with `ant apply` are recommended.